A support engineer at a university receives a ticket about one particular collection of Plugins. The ticket includes the collection's identifier, and he would like to look at that one record without reading through everything the organization has.

For this he can use Get Plugin Marketplace, one of the beta organization endpoints in the Claude API. Plugins live in plugin marketplaces, and this endpoint retrieves a single marketplace by its ID. The ID goes in the path, in place of `{marketplace_id}`:

```
GET /v1/organizations/plugin_marketplaces/{marketplace_id}
```

The HTTP method matters here. A `GET` on this path retrieves the marketplace, while a `POST` on the same path is the separate Update Plugin Marketplace operation, which sets a default installation setting. Since the engineer only wants to look, `GET` is the request to send.